Fixer agents that clear compile errors in the Claude Code Migration Kit cannot run the compiler themselves. They draw their work from a machine queue, which is the error list of one survey build cut up by module; that build grades all of the translated code at once. This arrangement is Step 4, "Compile", and its artifacts in the kit are the prompt `prompts/05-survey-build.md` and `templates/settings.json`, which holds the bans.